**Finding what delays a token response to Claude**

Claude treats an OAuth flow as failed when a remote MCP server's response misses its time window, and the delay can come from two places. An intermediary such as a WAF (web application firewall), API gateway, or reverse proxy may be holding the response, which the developer should rule out. The response may also be buffered behind upstream work when slow downstream calls are involved. Returning headers and body without that buffering is the job of the connector's token endpoint.